**Choosing a name for a new organization plugin marketplace**

A Claude Team or Enterprise owner who tries to call a plugin marketplace `life-sciences` or `agent-skills` will need a different name, as neither can be used. The same holds for `anthropic-plugins`, `anthropic-marketplace`, `claude-plugins-official`, `claude-code-plugins` and `claude-code-marketplace`. A name made to pass as one of Anthropic's official marketplaces gets blocked as well, even when it isn't one of those seven, which make up the list of reserved marketplace names.